Application order sets the numbering of the proposed changes in a Claude API cost-optimization report produced by `/claude-api cost-optimize`. Free wins, which lower the bill without lowering output quality, take the first numbers. Effort and budgets follow, and model choice comes last. Every numbered diff also carries one of three tags showing its status: *applied and measured*, *proposed*, or *needs an eval*.